**Screening shell commands for three kinds of risk**

Destructive operations (rm -rf, dd, mkfs and the like), privilege escalation through sudo, and network operations without user consent are the three things an LLM is asked to look for in one Claude Code plugin hook example. The verdict requested is 'approve' or 'deny', with an explanation. The command reaches the prompt through `$TOOL_INPUT.command`:

```json
{
  "type": "prompt",
  "prompt": "Command: $TOOL_INPUT.command. Analyze for: 1) Destructive operations (rm -rf, dd, mkfs, etc) 2) Privilege escalation (sudo) 3) Network operations without user consent. Return 'approve' or 'deny' with explanation.",
  "timeout": 15
}
```

Placed under `PreToolUse` with the `"Bash"` matcher, this entry is the prompt-hook version of Bash validation in the plugin-dev hook migration guide.